ARR = monthly_revenue × 12 is the sample of an exact formula that Claude should capture when interviewing an analyst about the 2-3 most-requested metrics and how they are calculated. Alongside formulas, Claude listens for which tables and columns supply each metric and for the time period convention, for instance calendar month or trailing 7 days. This is the Key Metrics question of data-context-extractor, a skill in the Data Analyst plugin of Anthropic's anthropics/knowledge-work-plugins repository.